Several postdocs tell their institute's Owner that they can't hook up the department cluster and see only a **Request access** button at claude.ai/science.

Members may see that button when the **Remote Control** setting is off, which is its default on Team and Enterprise plans. The Owner can review the requests on the **Requests** tab in **Organization settings**, and finds the switch in **Organization settings > Claude Science**. It appears after Claude Science is set up and isn't available to every organization yet.

Turning it on lets members connect a server or cluster with remote control. If **Members' computers** is also on, members can run code directly on their own computer where supported, with less protection for their files. The change reaches beyond Claude Science too: changing **Remote Control** here also changes it in Claude Code.